**Q: Honest question from a beginner: when is time to first output actually worth optimizing in a Claude API app?**

Optimize it when a person watches the reply stream in. Time to first output (TTFT) is how long it takes for the first text or tool call to appear, after any thinking, and a streaming chat is the typical place where that wait matters. If your app doesn't stream, first-output timing means little until you add streaming. You can still choose TTFT as your metric in `/claude-api latency-optimize`, which uses your choice and says plainly what the numbers can and can't show. For a chat or agent whose user wants the finished result, the whole task's time is usually the wait that matters.